Renewal season is near, and the chief operating officer of a recruiting software startup wants to know how hard it would be for her biggest clients to move elsewhere. The Scale stage chapter of Anthropic's "The Founder's Playbook: Building an AI-Native Startup" suggests asking Claude to help build a workflow integration audit for the top ten customers. For each one, the audit documents four things: the automations the customer has built, the integrations it depends on, the team workflows that run through the product, and the startup's own estimate of the customer's switching cost. These items track the guide's account of workflow lock-in, in which a product becomes harder to leave as it gets embedded in how users actually work. The completed audit then becomes the basis for asking Claude to find patterns across the group.